Switching an Anthropic workspace to another encryption key or another user profile means building a second workspace in Terraform and migrating to it, since the original's values are fixed once set. Planning cannot catch every attempted change: a value unknown until apply, like the `id` of a resource created in that same plan, gets through, and a mismatch then fails the apply while leaving the workspace untouched. The workspace and its key also need matching user profiles, or none on either side. These rules govern `external_key_id` and `user_profile_id` on the Anthropic Terraform provider's `anthropic_workspace` resource.